Customers of a survey product define their own answer fields, and the backend asks Claude Opus 5.6 to sort free-text replies into that shape. The backend treats every failed request as final and marks the survey as broken. A few surveys now carry that mark after a 429 or 529 error.

The backend uses structured outputs, the Claude API feature that takes a JSON schema and shapes the response to it. The API can return a 429 or a 529 error when it compiles a JSON output schema for a Claude Opus 5.6 request, and clients should retry both.

The error handler should therefore branch on the status code, resending on 429 and 529. A 400 error calls for a different response: most keywords that aren't part of JSON Schema cause one, and the fix there is to remove them from the schema.